The SDK method `client.beta.sessions.events.send()` has no general status precondition in Claude Managed Agents: events can be enqueued on a session at any time. There are two exceptions. While a call is waiting on the client (`stop_reason: requires_action`), or while the session is paused at its budget (`budget_reached`), only settle events are accepted. These are events that resolve existing work, such as `user.custom_tool_result`, and a `user.message` is refused with a 400. When async tools are in use, a session waiting on the client usually accepts a `user.message` as well.